Suppose a Security posture attestation ends automatically and the Activity Feed in Anthropic's Compliance API records an `org_security_control_attestation_updated` activity with `action` set to `lapsed`. If someone then saves the same value again, the next activity does not use `attested`; its `action` is `renewed`. In each of these two activities the value fields match, because `status` and `previous_status` are equal whenever the action is `lapsed` or `renewed`.